With no checklist and no past example, a food bank's developer was ready to skip review and just message the agent: "Build next month's volunteer schedule in .xlsx."

The task description is enough for a first rubric. In Claude Managed Agents (beta), an outcome has a grader score each iteration against a required rubric. Draft 5-10 concrete criteria covering format, required content and quality floor, and mark them as a starter to tune instead of dropping the outcome. In the Python SDK:

```python
# Starter rubric: tune these criteria
RUBRIC_MD = """
- Output is one .xlsx file
- Columns include date, shift, role and volunteer
- Every open day of the month appears
- Each shift has a named lead
- Nobody has overlapping shifts
"""
client.beta.sessions.events.send(
    session_id=session.id,
    events=[{
        "type": "user.define_outcome",
        "description": "Build next month's volunteer schedule in .xlsx",
        "rubric": {"type": "text", "content": RUBRIC_MD},
    }],
)
```

The agent starts on receipt, so no kickoff `user.message` is sent.